A chief information officer at a federal agency worries that approving an AI tool will take years, and his deputy asks whether they would have to start the whole review from nothing.

Anthropic's answer is Claude for Government, which is delivered through a FedRAMP High authorized environment. Because the environment is already authorized, Anthropic says, agencies "build on an assessed package, not from zero." The company describes the result this way: "Capabilities reach the mission in weeks, not years." That timeline is Anthropic's own claim.

The CIO has other routes to consider as well. Claude is also available to government through Amazon Bedrock and through Google Cloud Vertex AI.